**Resumable Messages on the two Amazon Bedrock offerings**

Resumable Messages, a beta feature of Claude Platform, let a single assistant turn stretch over several Messages API requests. When a long response pauses, the API can return a resumption token, and a later request uses it to continue the turn. Amazon Bedrock appears twice in the feature's availability, once as Amazon Bedrock and once as Amazon Bedrock (bedrock-runtime), and the two model lists are not identical.

| Model | Amazon Bedrock | Amazon Bedrock (bedrock-runtime) |
| --- | --- | --- |
| Claude Fable 5.2 | Not listed | Beta |
| Claude Mythos 5.2 | Not listed | Beta |
| Claude Fable 5.1 | Beta | Beta |
| Claude Mythos 5.1 | Beta | Beta |
| Claude Fable 5 | Beta | Beta |
| Claude Mythos 5 | Beta | Not listed |
| Claude Opus 5.5 | Beta | Beta |
| Claude Opus 5 | Beta | Beta |
| Claude Opus 4.8 | Beta | Beta |
| Claude Sonnet 5.5 | Beta | Beta |
| Claude Sonnet 5 | Beta | Beta |
| Claude Haiku 5.5 | Beta | Beta |

Nine models are shared. Three rows differ: Claude Fable 5.2 and Claude Mythos 5.2 belong only to bedrock-runtime, while Claude Mythos 5 belongs only to Amazon Bedrock. Claude Opus 5.6 and Claude Sonnet 5.6 are absent from both columns.

Two restrictions accompany these lists. On bedrock-runtime, the feature is reachable through InvokeModel only, and Converse does not support it. AWS GovCloud is excluded for both offerings, whichever model is chosen.